An observability specialist at an insurance broker has pointed the Claude Office add-in's traces at his own collector, but that collector only accepts requests that carry credentials. He needs a way to attach them.

The `otlp_headers` manifest key in the `claude-for-msft-365-install` plugin supplies authentication headers for the OpenTelemetry collector named in `otlp_endpoint`. Its format matches the standard `OTEL_EXPORTER_OTLP_HEADERS` variable, a comma-separated list of pairs:

```text
key1=value1,key2=value2
```

He must URL-encode the value in the manifest. The `build-manifest.mjs` script counts `otlp_headers` among the sensitive settings, which it places after the `#` in the taskpane URL, while ordinary settings become query parameters.